A data engineer is following a tutorial that connects an agent to a MongoDB database. He grabs the container image from the new home of Anthropic's sandbox examples and finds that the Python database driver is missing.

He picked the wrong image. The old `docker/` image in the self-hosted sandboxes directory of anthropics/claude-cookbooks bundled `pymongo` for the MongoDB Atlas cookbook, `CMA_with_mongodb_atlas.ipynb`, a notebook for Claude Managed Agents, Anthropic's hosted runtime for stateful, tool-using agents. When the sandbox examples moved to anthropics/claude-quickstarts, that image stayed in claude-cookbooks. It moved next to the rest of the notebook's support code, at:

```
mongodb_on_cma/self_hosted_sandbox/
```

The `docker/` directory in the claude-quickstarts self-hosted sandboxes is the general-purpose version, and it comes without `pymongo`. For the MongoDB Atlas notebook, he needs the image in claude-cookbooks.